**Q: I'm an admin. How do I stop our developers from running Claude Code in the mode where it never asks permission?**

That mode is `bypassPermissions`, in which Claude Code runs everything without asking. Turn it off with `permissions.disableBypassPermissionsMode`:

```json
{
  "permissions": {
    "disableBypassPermissionsMode": "disable"
  }
}
```

The value is the string `"disable"`, not a Boolean, and it is the only value the key takes. By default the key is unset. Any settings file can hold it: user (`~/.claude/settings.json`), project (`.claude/settings.json`), local (`.claude/settings.local.json`), or managed. Since you want to enforce organizational policy, put it in managed settings, the ones your organization deploys, which is where it typically goes.